"Never change any files" appears three times in the system prompt of Henrik's agent, which reviews manuscripts for a small publisher. He would rather the ability to alter a manuscript were simply absent.

Managed Agents lets him switch off individual built-in tools. The `agent_toolset_20260401` entry in an agent's `tools` array has a `configs` list of per-tool overrides, and each override takes an optional `enabled` field, a boolean or null. It controls whether that tool is enabled and available to Claude, and it overrides the `default_config` setting for that tool.

```json
{
  "type": "agent_toolset_20260401",
  "configs": [
    {"name": "write", "enabled": false},
    {"name": "edit", "enabled": false},
    {"name": "bash", "enabled": false}
  ]
}
```

These three tools are then unavailable whatever `default_config` says. Henrik creates the agent through the Claude API's `POST /v1/agents`, a beta endpoint that needs `managed-agents-2026-04-01` in the `anthropic-beta` header.